**A Python coding helper without the URL-fetching tool**

A small agency builds an internal helper that edits client codebases and runs tests. Its Python developer wants everything the helper normally gets, minus the tool that pulls down a page from a given link.

Claude Managed Agents (beta) covers this in one call of the Python SDK, `client.beta.agents.create`. Include the built-in toolset, then disable `web_fetch` in its `configs` list:

```python
agent = client.beta.agents.create(
    name="Coding Assistant",
    model="claude-opus-5-6",
    tools=[
        {
            "type": "agent_toolset_20260401",
            "configs": [
                {"name": "web_fetch", "enabled": False},
            ],
        },
    ],
)
```

The toolset enables all eight tools by default, so this `claude-opus-5-6` agent keeps seven of them. That includes `web_search`, a separate tool that needs its own entry if the agency wants it off as well.